A school district's phone administrator is moving a teacher from one campus to another and needs to change the Zoom Phone name lookup list for each campus separately. The Zoom Phone API offers site-level versions of its Dial by Name Directory operations, with the site's ID in the path.

```
GET    /phone/sites/{siteId}/dial_by_name_directory/extensions   ListUsersFromDirectoryBySite
POST   /phone/sites/{siteId}/dial_by_name_directory/extensions   AddUsersToDirectoryBySite
DELETE /phone/sites/{siteId}/dial_by_name_directory/extensions   DeleteUsersFromDirectoryBySite
```

He sends DELETE with the old campus's `siteId` to remove the user, POST with the new campus's `siteId` to add her, and GET to list the users in either site's directory. The operation IDs end in `BySite`, which separates them from the three operations on `/phone/dial_by_name_directory/extensions`. All are listed in `skills/rest-api/references/phone.md` in the partner-built Zoom plugin of Anthropic's knowledge-work-plugins repository.